# Setting the cache lifetime for Claude Code requests outside your conversation

Subagents, workflows, forks, and compaction don't follow the cache lifetime you pick for your main conversation; they sit in a separate bucket with separate controls. Giving them an hour, or holding them to five minutes, takes a value of `1h` or `5m`, and Claude Code disregards any other string. The feature works from v2.1.242 onward. In settings the key is `subagentPromptCacheTtl`, and in the environment it is this variable:

```bash
export CLAUDE_CODE_SUBAGENT_PROMPT_CACHE_TTL=5m
```